`client.organization.invites.retrieve` fetches one Claude Enterprise invite in the Python SDK. It takes the invite's ID and maps to the Admin API endpoint `GET /v1/organizations/invites/{invite_id}`, for which the Enterprise Admin API key needs the `read:members` scope. This example prints the address and state of a known invite:

```python
import anthropic

client = anthropic.Anthropic()

invite = client.organization.invites.retrieve("invite_01QrStUvWxYzAbCdEfGhIj")

print(f"email: {invite.email}")
print(f"status: {invite.status}")
```